**What do the invite statuses mean in Claude Enterprise?**

*I posted to `/v1/organizations/invites` and expected the person to be a member right away. The invite says `pending`. Did something fail?*

The call worked as designed. Creating an invite through the Admin API sends an invitation email, and the recipient becomes a member only by accepting it. Until then the invite reads `pending`. It changes to `accepted` once the person accepts, or to `expired` if its `expires_at` time passes first. The server assigns `expires_at`, so read the value from the invite. Accepting an invite is one of two ways into a Claude Enterprise organization. The other is the organization's single sign-on, where that is configured.